A screenwriting assistant built on `claude-fable-5-2` is about to launch, and its C# developer wants declined requests to get a second chance without choosing and maintaining a backup model by hand.

Server-side refusal fallbacks in the API's `"default"` form fit. They are a beta feature, so the request goes through `client.Beta.Messages` with the `MessageCreateParams` from `Anthropic.Models.Beta.Messages`, and two properties are added:

```csharp
Fallbacks = new Default(),
Betas = ["server-side-fallback-2026-07-01"],
```

A decline in a category with a recommended fallback is then re-served by that model; other refusals stand. These two lines belong by default in code for `claude-fable-5-2`, `claude-fable-5-1`, `claude-opus-5-6`, `claude-opus-5-5`, `claude-opus-5`, `claude-sonnet-5-6` and `claude-sonnet-5-5`. Server-side fallbacks are documented only for the Claude API and Claude Models on Google Cloud (Anthropic managed), so the deployment target should be one of those two.